A 413 from `POST /v1/organizations/plugin_marketplaces/validate_archive` means the uploaded zip exceeded 32 MB. Sending a part without a filename, a second archive part or an extra form field produces a 400. The upload that works is a single named file part, compressed with DEFLATE or STORE, containing the marketplace directory either at the zip's root or inside one wrapping folder (the layout of a Git host's download). With curl, that part is `-F 'archive=@/path/to/archive'`. It fills the `archive` field of the Plugins API's Validate Plugin Marketplace Archive endpoint, offered to Claude Enterprise organizations except those with HIPAA readiness enabled.